The `--env` option of `claude mcp add` saves an API key for an MCP server in whichever file the chosen scope writes to, and anyone who has that file can read the key. At user scope the file is `~/.claude.json`, which sits in your home folder outside the repository and never gets committed with the project. Keep keys out of the shared `.mcp.json` that Claude Code uses at project scope. In this example, `YOUR_KEY` stands for your real API key:

```bash
claude mcp add --env ROOMS_API_KEY=YOUR_KEY --scope user rooms -- \
  uvx --from "mcp[cli]==2.4.0" mcp run /path/to/server.py
```